**SSO group role mapping changes in the Claude Compliance API**

After an organization's single sign-on (SSO) group role mappings are updated, the feed at `GET /v1/compliance/activities` shows that the update happened and carries its `actor`. It does not show which groups or roles were involved, since the record contains neither the earlier mappings nor the new ones. Alongside `actor` there are just the optional `type`, `id`, `created_at`, `organization_id` and `organization_uuid` fields. The Claude Compliance API type for this event is `org_sso_group_role_mappings_updated`.